**Q: My remote server shows as `cached`. I assumed Reconnect would wipe its saved tool list. Does it?**

Not on a `cached` server. In Claude Code's `/mcp` panel, **Reconnect** on a server with the `cached` status connects it right away and keeps its entry in the discovery cache, the store of tool lists saved from previous sessions (v2.1.221 or later).

These actions in a server's menu do discard the entry:

- **Disable**
- **Clear authentication**
- **Reconnect**, when the server is connected or has failed

Once the entry is gone, the next connection to that server fetches the tool list from the server itself instead of reading it from the cache.